A Compliance API integration on Claude Enterprise can find that sessions from users' machines still appear with their metadata while the messages endpoint answers 503 Service Unavailable. That pattern is what occurs when the organization's own encryption key can't be used. The transcript content depends on the key because local session transcripts are among the data encrypted under CMEK, the customer-managed encryption key feature.